**I'm new to this. If I let Claude walk me through setting up the TypeScript MCP server for Managed Agents, it should ask which app I'm using before giving me steps, right?**

Yes. The CLAUDE.md of the MCP server (TypeScript) × Claude Managed Agents quickstart, in anthropics/claude-quickstarts, tells Claude to read `./skill.md` and walk you through it, asking first which client you are targeting. Your answer selects one of two paths. Claude Desktop and Claude Code take the stdio path. For claude.ai, the path is HTTP, a deployment and a connector. Claude is then told to follow the checklist for the path you chose.